**Code review: summarizing Claude Code Security project activities in Python**

This function labels activities returned by the Compliance API endpoint `GET /v1/compliance/activities`.

```python
def summarize(activity):
    kind = activity.get("type")
    if kind == "claude_code_security_scan_project_member_updated":
        if activity["action"] == "member_removed":
            return "lost access"
        if activity.get("access_via") in ("owner", "member"):
            return "authorized change"
        return "unauthorized change"
    if kind == "claude_code_security_scan_project_updated":
        labels = {"created": "new project", "archived": "archived project"}
        return labels[activity["action"]]
```

**Comment 1: "lost access" is sometimes false.** When a member becomes the scan project's owner, an event captured by a `claude_security_scan_project_ownership_transferred` entry, that member is also recorded as `"member_removed"`. They keep access as the owner. Check for the ownership transfer before choosing this label.

**Comment 2: the authorization test accepts too little.** The optional `access_via` field says how the actor was authorized, and it has more values than `"owner"` (the project's owner) and `"member"` (an individually added member). The value `"organization_share"` means the project is shared with the actor's organization. The value `"organization_admin"` means an administrator of the organization's security scanning acted. The value `"organization_capability"` means the actor used an all-projects capability such as "Manage all projects", which applies to every project in their workspace. The field can also be `"unspecified"`, null or absent. Report the value itself and drop the "unauthorized change" label.

**Comment 3: the lookup table raises `KeyError`.** On `claude_code_security_scan_project_updated`, `action` is the state change applied to the project in `scan_project_id`, and it has ten values. The table handles two. The other eight are `"billing_pause_lifted"`, `"migrated"`, `"paused"`, `"resumed"`, `"settings_updated"`, `"unarchived"`, `"unpaused"` and `"unspecified"`. Note that `"resumed"` and `"unpaused"` are separate values, and both need entries.